**Ambiguous signals from Claude Tag Bundles and how to interpret them**

Many refusals from the Claude Tag API (beta, Claude Enterprise organizations only) name their cause. The four signals here are easier to misread. All concern Bundles, which hold instructions, repositories, plugins, credentials, and domain entries for Claude Tag.

**A `503` that never clears.** When each attempt to add to a Bundle returns `503`, the cause can be that the organization stores its data outside the US. In that case every try gets the same answer. A related refusal is more explicit: `403` `remote_sessions_not_enabled` on an add means that the organization isn't enabled to run Claude's sessions in the cloud.

**A bare `403` on a read.** The checks for organizations with restricted changes don't cover reads. The caveat is an organization that uses a customer-managed encryption key (CMEK), where any request, reads included, can return `403` without an `error_code`.

**A `403` on a request that only takes things away.** Shrinking a repository or plugin list isn't safe from refusal everywhere. Under a restricted compliance configuration, such as zero data retention, every `POST` returns `403` `compliance_configuration_restricted`, and that includes a removal-only replacement. An organization using CMEK can also see `403`.

**A plugin that is in the Bundle but missing from a session.** Count the plugins in all of the Bundles that the session draws on. After 200 in total, the session loads no more, however they are divided. Reading a Bundle's plugins shows what it holds and doesn't show whether a plugin loads.

The first three signals depend on how the organization is configured, and the Anthropic account team can tell you which changes it can make.